# Cost notes: what a refusal fallback is billed as and what `usage` shows

Teams that budget for Claude Platform traffic should know four things about the beta refusal fallback middleware in the Claude SDKs. The middleware is client-side code that resends a refused Create a Message request to other models from a list that the developer supplies.

**Credit depends on the model chosen.** The list accepts any model and any number of entries. Only the permitted fallback models qualify for credit, though. A model outside that set still answers, and it does so at its normal price.

**Credit also depends on a beta.** Refusals carry a credit token because the middleware adds `fallback-credit-2026-07-01` to each request that it handles. In Python, TypeScript, C#, Java and Ruby, that value is the default of the `betas` option. Go and PHP expose no such option and send the beta every time.

**A missing or bad token doesn't block a non-streaming answer.** Without streaming, the middleware retries each refusal whether a token came with it or not. When there is a token, it goes out with `mode: "best_effort"`, which means the retry survives even if the token fails. A successful fallback answer is therefore no proof that a credit was applied.

**`usage` covers one request.** For a non-streaming call, the returned message reports the `usage` of the last request in the chain. To see how many handovers happened, count the `fallback` blocks at the start of the message, one for each handover. PHP is the exception: it writes a block only for a retry that carried a token, so the count can be lower there. If the list runs out, the caller receives the final refusal unchanged.